Over the weekend, a tattoo studio's owner reworded the booking agent's prompt in the Claude Console. On Monday the developer's deploy ends with `This plan cannot be applied:` and a reason, then exits with `refusing to apply`.

`ant apply`, the `ant` CLI command that syncs Claude API resources with files, stops when a resource was changed, archived or deleted outside those files. The `--force` flag makes it proceed, overwriting the edit or creating a replacement:

```bash
ant apply --force
```

The flag overwrites other outside changes too, so the developer first checks that nobody made any. Wording worth keeping belongs in the agent's file before the run.

Pausing or unpausing a deployment also counts as an outside edit, including an automatic pause after a failed run. `--force` clears that refusal, but it doesn't unpause the deployment.